Naming a Primary Owner is part of the first step toward Anthropic-hosted configuration for Claude Desktop 3P. That person receives an emailed invitation once Anthropic has created a Claude Enterprise organization for the deployment. The remaining setup requires holding either the Owner role or the Primary Owner role in the new organization. The request itself goes to the company's Anthropic representative and asks for the Enterprise Admin Console.